Claude Code does not silently change model versions. If its answers seem less capable than you expect and no error appears, the usual cause is the state of the conversation rather than the model. Claude Code can move to a fallback model in specific cases, such as after an availability error when `--fallback-model` is configured. The first things to check are model selection, effort level, context pressure and stale instructions.